Tomás, a freelance developer, planned to treat the Claude API as a spare storage drive: keep his client's documents there as files and pull them back whenever the app needs them. His test fetch of one such document fails with HTTP status 400.

In the response body, `error.details.error_code` reads `file_not_downloadable`. The Claude API's Download File endpoint, `GET /v1/files/{file_id}/content`, returns this code when the file has `downloadable: false`. The reason is that only files generated by a tool, such as the code execution tool, can be downloaded, and no tool generated Tomás's document.

He therefore keeps his own copies of the client's documents in his own storage and uses the Download File endpoint for what it serves, namely the files that a tool generates.